Zain Lakhani, Chief AI Officer at the product analytics company Pendo, said in a Q&A with Anthropic that Pendo's users had changed. They used to be product managers looking at dashboards, and now they are "product engineers" shipping code. Pendo's product Novus is built for that persona. Lakhani said most of what Pendo now builds detects what is going on inside an application and cross-references it with the codebase to suggest fixes. His sample case was a funnel drop-off traced to a button positioned below the fold.